**I've tried three screenshot sizes with my Claude Opus 4.8 computer use bot and I'm still not happy with how it behaves. Is resolution the only knob I get?**

No, effort is a second one. The effort parameter trades Claude's intelligence against token spend, giving up capability for faster speed and lower cost, and experimenting with it can help tune how Claude Opus 4.8 behaves in computer use workloads. The levels are `low`, `medium`, `high`, `xhigh` and `max`. For agentic use cases, `xhigh` is the suggested starting point on Claude Opus 4.8. Test effort alongside image resolution on your own tasks, for example by holding screenshots at 1080p while changing the level, to find the settings that fit your use case.